Marcus founded a small mobile game studio and has no testing background. He has a loose worry, that builds feel shakier lately, but no idea which kind of analysis of the studio's Qase data would address it.

The Quality Supervisor plugin in the Claude marketplace includes `quality-supervisor`, which its listing describes as an "Autonomous QA quality supervisor for Qase." It routes quality questions to the right analysis, choosing among coverage gaps, failure triage, flakiness, and release readiness, and it produces evidence-backed reports. Marcus can state his question and leave the choice of analysis to that routing. Reading further under "What's included", he also sees a component named `PreToolUse`, which the listing describes with the words "Runs before a tool call". Both come with the plugin, which is driven through the Qase MCP server.